`enabled`, `network.allowManagedDomainsOnly` and `allowUnsandboxedCommands` are Boolean keys in the Claude Code managed `sandbox` block, and on v2.1.283 or later each falls back to its strictest value when invalid. The first two switch the sandbox or one of its restrictions on, so they count as `true`. `allowUnsandboxedCommands` loosens the sandbox, so it counts as `false`. The fallback lasts until you fix the value. Two cases are exempt: an invalid `failIfUnavailable` is dropped, and a quoted `"true"` or `"false"` counts as that Boolean.